**Q: What layers does Anthropic use to secure its agents?**

Three, stacked together. Anthropic lists them on the page for its January 20, 2027 webinar "How Anthropic secures its agents." The first is the model and its safeguards. The second is the controls that the user runs. The third is monitoring. Anthropic stacks them because it starts from the assumption that any single layer can fail, and presenters John Lopus and Liam Plambeck were to walk through each of the three during the session.